Simplifying nested structures is the second strategy for a Claude structured outputs schema that is too complex, tried after limiting strict tool use (`strict: true`) to critical tools. Deeply nested objects with optional fields compound complexity, so flatten them where possible. The third strategy is splitting: if many strict tools remain, consider dividing them among separate requests or subagents. Claude 5.5 and earlier models have one more step, which is to reduce the number of optional parameters.